**Worked example: A content generation pilot for an online catalog**

Suppose a retailer's content team wants to run the AI-powered content generation and marketing optimization pilot described in Anthropic's Enterprise AI Transformation Guide for Retail.

*Scope.* The pilot can include e-commerce product descriptions, category landing pages optimized for search engines (SEO), email campaigns with subject line variations, social media posts, and a description for every color/size variant. As the guide permits, the team begins with a low-stakes category and leaves hero products and brand campaigns for later.

*Controls.* A person reviews each piece before publishing, since all content requires approval before going live. The team also runs A/B tests, comparing AI-generated copy with a human-written baseline.

*Quality measures.* Two of the guide's three listed quality metrics fit this pilot directly: 95% accuracy in product information and brand voice consistency ratings. The third, customer service satisfaction matching or exceeding human agents, concerns service work.

*Expected value.* The guide claims that content teams produce descriptions faster while holding a consistent brand voice across thousands of SKUs (stock-keeping units), that creative resources shift from repetitive catalog work to strategic campaigns, and that new products reach the market sooner.

*Sharing results.* At a monthly "AI Showcase," the kind of cross-functional session the guide suggests, the team gives a live demonstration, shows before-and-after productivity or conversion metrics, and joins an open discussion of brand consistency, customer privacy and quality control. The guide anticipates this kind of spillover: after seeing product description generation, visual merchandising may envision AI-assisted image tagging and search optimization.